Quantifying what technical debt costs in developer productivity is how Anthropic and Deloitte frame the business case for modernization. Their implementation guidance concerns a phased approach, beginning with a pilot and extending to enterprise-wide transformation. Both topics are listed among the learning points of the companies' on-demand webinar, whose full title is "Transform Legacy Systems into Strategic Assets: Code Modernization with AI."